`multiagent` is optional in a Claude Managed Agents (beta) `agents.update()`, and leaving it out keeps all of the stored block. The block holds the agent's multiagent configuration, including the `workflows` member for dynamic workflows when its type is `multiagent_20261001`. An update without the field triggers neither a merge nor a replacement, so the configuration is the same after the call as before it.